The `custom_id` field links each Message Batch result in the Claude API back to the request that produced it. It is needed because the Retrieve Message Batch results endpoint (`GET /v1/messages/batches/{message_batch_id}/results`) makes no guarantee that results follow the order of the original requests. The first line of the returned `.jsonl` file may belong to any request in the batch, so match on `custom_id` and not on line position.